Two releases of Anthropic's Ruby SDK in spring 2026 flagged older Claude models as deprecated. The later one, version 1.45.0 from 2026-06-05, applied to a single model, Claude Opus 4.1. The earlier one, version 1.34.0 from 2026-04-14, applied to a pair of models, and those were Claude Opus 4 and Claude Sonnet 4.